Late and out-of-order Access Transparency events are caught because each scheduled verification of the beta transparency log backs up before reading the Activity Feed. It begins 7 days (by `created_at`) earlier than the newest event the prior run read, comfortably beyond the 2 business days the feed takes to deliver. The same window is a limit: older history goes unread, so spotting an old event dropped from or rewritten on the feed requires retained exports and a new export of that range to compare. The duration is adjustable through the `--overlap` flag of `axt-verify`.